A port with no route is where unauthenticated endpoints go when you run an MCP tunnel for Claude Enterprise. A route, which carries requests from the tunnel's proxy to a Model Context Protocol (MCP) server, exposes each path on its internal host and port. An endpoint that must work without authentication, such as a health check, a metrics endpoint or an MCP server with no sign-in, has to stay off any routed port. OAuth metadata, token and registration endpoints are the exception and can remain on the route's port.